**I assumed I could type a field as a plain dictionary and let Claude decide what goes in it. Is that fine when I'm asking for schema-shaped JSON?**

That assumption doesn't suit structured outputs on the Claude API, the feature where you send a schema in `output_config.format` and get matching JSON back. A map, dictionary or record type names no keys, so the schema gives Claude no keys to fill. Spell out every key of each object instead. With Zod in the TypeScript SDK, that looks like this:

```typescript
import { z } from "zod";

const ContactInfoSchema = z.object({
  name: z.string(),
  email: z.string(),
  plan_interest: z.string(),
  demo_requested: z.boolean()
});
```

All four keys appear in the schema. The advice is the same whether you write a raw JSON schema or describe the structure as a type in your SDK's language.